**If our policy service goes down and the helper errors out, Claude Code just falls back to the static settings, right?**

No. When the startup run of a `policyHelper` fails, Claude Code prints the reason and refuses to start. The refusal applies to interactive sessions, `claude -p`, Agent SDK sessions, background sessions, and most subcommands, so headless use doesn't avoid it.

This behavior is deliberate. If developers need to keep working through an outage of the remote service your helper depends on, build the resilience into the helper: have it keep its own cache, serve the cached policy in the usual `managedSettings` envelope when the service is unreachable, and exit `0`.